**Q: I figured the pixel check in TikTok Ads Skills by PaidSync.ai only looks at the TikTok Pixel. True?**

No, it covers the Events API as well. The skill is `tiktok-pixel-events-check`, and the question it sets out to answer is whether TikTok is told about the sales and leads an account optimises for. To do that, it checks each key event received by the TikTok Pixel and by the Events API. Its checks also include deduplication by event ID and the click ID.